An AI agent that receives much higher-level goals, devises its own tasks and then spins up its own engineering team to carry them out would be doing more than the job of an individual contributor (IC) engineer. This was described to Anthropic as a far-out vision for the future. The person describing it was Walden Yan, co-founder and CPO of Cognition, and the agent he had in mind was Cognition's AI software engineer, Devin.